**Q: A colleague suggested padding our annual forecast so suppliers quote lower. My instinct is that this backfires. Am I being too cautious?**

A: Your instinct matches the guidance in the Claude for Manufacturing plugin. The bid-comparability reference of its supplier-quote-request skill says, "Never inflate the forecast to get a better price." Its reasoning is that a padded forecast produces a price the supplier cannot hold, so a renegotiation follows. That renegotiation arrives at the worst possible moment, usually once the alternate source has already been qualified and the leverage has moved. The same reference says any forecast or estimated annual usage in a quote request should be clearly labelled as a forecast.